Lena, a platform engineer, wrote a small check that runs before each action her deployment agent takes and approves anything on her team's safe list. She is puzzled that some approved commands still get blocked, while others still stop for confirmation.

Her check is a hook, and in the Claude Agent SDK hooks are the first step of permission evaluation. A hook can deny a tool call outright or pass it on. Returning `allow` doesn't skip the next two steps: Claude Code evaluates deny rules and ask rules regardless of the hook result.

A matching deny rule therefore still blocks the call, and an applicable ask rule still sends it to the `canUseTool` callback, the approval function her app supplies. If Lena wants those commands to run unprompted, she has to change the deny or ask rules that match them.